**Q: Compliance API activity feed shows `member_usage_ring_enabled` with `previous_value: null`. Bug?**

No, that null has a defined meaning. In the Claude Compliance API feed (`GET /v1/compliance/activities`), `member_usage_ring_enabled` is an entry in the `updates` array of a `ClaudeOrganizationSettingsUpdated` activity. It records a change to the organization setting that shows members a usage ring in the message box. Its `current_value` and `previous_value` are each a boolean or null. A null `previous_value` says the setting had not been set for the organization before the change, and that state reads as off. This entry therefore means the usage ring went from off (never set) to on:

```json
{
  "type": "member_usage_ring_enabled",
  "current_value": true,
  "previous_value": null
}
```